Before Claude can sign in to websites with stored 1Password logins, a user on a paid Claude plan has to have both sides in place on a Mac. From Anthropic, that means Claude Desktop and Claude in Chrome. From 1Password, it means an account (individual, family or business), the desktop app and the browser extension. Team and Enterprise users also depend on an Owner enabling it for their organization. Together these are the requirements of the 1Password for Claude beta.